The service that hosts a team's Claude access determines which class its PHP code instantiates. Anthropic's official PHP SDK covers four destinations:

| Destination | Client class |
|---|---|
| Claude API | `Anthropic\Client` |
| Amazon Bedrock | `Anthropic\Bedrock\MantleClient` |
| Google Vertex AI | `Vertex\Client` (after `use Anthropic\Vertex;`) |
| Microsoft Foundry | `Foundry\Client` (after `use Anthropic\Foundry;`) |

A team with a Google Cloud project picks the Vertex row, for example:

```php
use Anthropic\Vertex;

// Needs `composer require google/auth`.
$client = Vertex\Client::fromEnvironment(
    region: 'global',
    projectId: 'my-project-id',
);
```

Three of the four classes have the short name `Client`, so the namespace tells them apart.